Half of the busy claude.ai projects at a fitness app company are missing from a developer's list of IDs. Her job makes one call to the Claude Enterprise Analytics API, Get Chat Project Usage, and every absent project is of the newer kind.

That API lists each kind of project separately. Get Chat Project Usage covers classic projects, and the new projects experience has its own endpoint:

```
GET /v1/organizations/analytics/projects
```

Calling both and collecting `project_id` from each fills the gap. Both need the Analytics API turned on and the `read:analytics` scope. They list projects with activity in the requested period, which for classic projects means chat activity. The IDs can then go to the project tag endpoints (beta, header `ce-project-tags-2026-10-09`).